# Questions and answers on installing cwc-makers and what it contains

**How is the cwc-makers plugin added to Claude Code?**
One command installs this onboarding plugin for the Code-with-Claude Makers Cardputer kit from the `claude-plugins-official` marketplace:

```
/plugin install cwc-makers@claude-plugins-official
```

**What is inside it?**
There are three components, and each is user-invocable.

| Path | Type | Invoked as |
|---|---|---|
| `commands/maker-setup.md` | slash command | `/maker-setup` |
| `skills/m5-onboard/` | skill | `/m5-onboard` |
| `skills/cardputer-buddy/` | skill | `/cardputer-buddy` |

**Which one should a new user type first?**
`/maker-setup` is the intended way in. It clones the upstream repository, `moremas/build-with-claude`, and then runs the whole onboarding for the M5Stack Cardputer-Adv.

**Do the two skills run only when called by name?**
No. A user can type `/m5-onboard` or `/cardputer-buddy`, and Claude also auto-triggers these skills when they are relevant.

**Does anything have to be linked into the user's skills folder?**
No symlinks into `~/.claude/skills/` are needed. The skill content is vendored, or copied into the plugin, from `moremas/build-with-claude`, so that Claude has the domain knowledge in context.

**Is there anything to consider before installing?**
The marketplace README tells users to make sure they trust a plugin before installing, updating or using it. It says that Anthropic does not control what MCP servers, files or other software are included in plugins and cannot verify that they will work as intended or will not change.